Pasting errors into the chat is the way to fix an interactive tool that Claude built. When something breaks, such as a structure that won't highlight or a system tab that stops filtering, copy the error message into the conversation or describe what you are seeing. Claude can trace the logic and identify the issue, so you don't need to debug the code yourself.